# Troubleshooting: scheduled Claude Code work is running in the wrong place

Claude Code can schedule work in three ways: cloud scheduled tasks (previously routines), Desktop scheduled tasks, and `/loop`. Only the first runs away from your computer. Several common problems come from picking one while expecting another.

### "I set up `/loop`, but I want the job to run with my laptop closed"

`/loop` and in-session scheduling create local tasks that live within an open CLI session on your own machine. For work that continues with the laptop shut, create a cloud scheduled task at claude.ai/code/routines, or run this in the CLI:

```
/schedule
```

The command requires a claude.ai subscription login. Cloud scheduled tasks in Claude Code are a research preview for Pro, Max, Ultra, Team, and Enterprise plans, and their behavior, limits, and API surface may change.

### "My scheduled job needs files from my own disk"

Use a Desktop scheduled task. It is a local scheduled task, it executes on your machine, and it can reach local files. A cloud scheduled task is built from a prompt, repositories, and connectors, and executes on Anthropic-managed cloud infrastructure or on your organization's self-hosted environment when routed there.

### "My cloud task needs a variable, a setup step, or network access"

Those settings belong to the cloud environment, which configures environment variables, setup scripts, and network access for cloud sessions.

### **History** shows "The last run didn't start because its environment couldn't be found or used."

Open the menu beside the task's name on its detail page, choose **Edit**, and check the cloud environment selector. **Unavailable environment** means that the environment was archived or is no longer available to your account, so select another and save. Otherwise, retry with **Run now**, or switch environments and save.